**I've been clicking around the admin settings and can't find where to hook an AWS role up to Claude Tag. Also, I don't run our AWS account. Is that a blocker?**

Open **Claude Tag** in the admin settings sidebar and go to the **Federated agent access** page (`claude.ai/admin-settings/claude-tag/federated-cloud-access`). AWS roles are connected in its **Cloud roles** section. You must be an organization Owner, or an admin with full Claude Tag management permission, to connect one.

Not running the AWS account is fine. Give the person who manages it the values from the Claude console and the trust policy, and they can create the identity provider and IAM role. The console steps still need an organization Owner or a Claude Tag admin.